The Owner role is what a person needs to run setup for Claude Tag, Claude's presence in a team's Slack channels on Team and Enterprise plans. Setup pairs a Slack workspace and turns Claude Tag on, and only an Owner can do either of those. The role must be held in the Claude organization being set up, since roles are per organization. Someone without it can ask an Owner to run setup or to promote them at `claude.ai/admin-settings/members`.